`/v1/sessions/{session_id}/events/stream` is the session-level event stream in Claude Managed Agents (beta), and it is considered the primary thread. It carries a condensed view of activity across all of the session's threads. For subagents, the stream shows the start of their work, the end of their work, and blocking events such as tool permission requests. Their full activity does not appear on it.